**Questions and answers on Working Memory in AI models**

*What does "Working Memory" mean?*
In Claude Academy's AI Capabilities and Limitations course, it is the fact that an AI model has a context window, a workspace with a fixed size. Material inside the window is available to the model's attention, and material outside it is not.

*How does it relate to the 4D framework?*
The course links Working Memory to Description: Working Memory is what Description acts on. A user who understands the window knows how to structure context, when to front-load (put the important material first), and when to start a fresh conversation.

*Which product features address the limit?*
Memory features, compaction, projects or workspaces, larger context windows and multi-agent workflows all serve this purpose. The course pictures the window's limit as a cliff, and these features exist to move that cliff further out.

*What is standing context?*
It is background set up ahead of time so that a user no longer has to re-explain the same things to the model. A project, saved instructions and uploaded reference docs are all examples.

*Does every task need standing context?*
No. Some tasks need it before they are worth running at all, and others work fine cold, from a bare request. The course suggests going through a list of one's own tasks and marking which kind each one is, then picking one piece of standing context to set up first.